A production planner asks how to reach an older scheduling system whose vendor offers no official connector, and she dreads being told to go look around online herself. In the Claude for Manufacturing plugin, the custom-connector skill treats that answer as skipping the work: "A community MCP might exist, worth ten minutes of your time" is the rung skipped. Tier 2 on the skill's access ladder is a community MCP, and Claude is told to search for one with the tools available and report what came back, marked community and unverified. If the session has no search tool, Claude says the rung was not checked and why. It then lands on a tier in the same turn, with reasons: Tier 2 found and reviewed, or Tier 3 (a documented API) because nothing at Tier 2 was found or fit. Leaving that call to the planner does not count as landing.